A finance analyst's monthly spreadsheet export lists each employee's Claude usage and spend next to an email address, with an activity overview on a second tab. The export reads from the Claude Enterprise Analytics API. After its developer moves it to Claude API version `2026-10-21`, the email column and the overview tab both come out empty.

Two fields were renamed, and `2026-10-21` responses omit the old names. In the per-user usage reports and the per-user cost reports, the address formerly at `actor.email` is now at `actor.email_address`. In activity summaries, the field called `summaries` is now `data`.

The repair is to read `actor.email_address` in the code for both per-user reports and to read `data` where the overview tab is filled. Anthropic's SDK versions that send `2026-10-21` have also removed the old names from their types.